# Five European Languages in Claude's Global-MMLU Results

Global-MMLU carries the MMLU (Massive Multitask Language Understanding) test set into 42 languages. Anthropic reports results for English and 14 other languages on four models: Claude Fable 5.2, Claude Opus 5.6, Claude Sonnet 5.6 and Claude Haiku 5.5.

## Test conditions

The scores are zero-shot, so the model sees no solved examples first. Every run uses adaptive thinking with the effort level set to `max`. Questions that safety classifiers blocked, or that received no answer, are left out, and these make up at most 1.7 percent of the questions behind any score.

## Results

Each number is a percentage of the same model's English score, which is set to 100%.

| Language | Fable 5.2 | Opus 5.6 | Sonnet 5.6 | Haiku 5.5 |
| --- | --- | --- | --- | --- |
| Spanish | 99.8% | 99.6% | 99.2% | 98.1% |
| Portuguese (Brazil) | 99.4% | 99.3% | 99.1% | 98.1% |
| French | 99.6% | 99.2% | 99.0% | 97.7% |
| Italian | 99.5% | 99.3% | 99.0% | 97.7% |
| German | 99.5% | 99.1% | 98.8% | 97.4% |

## Interpretation

Read down a column, never across a row. Each column has its own English baseline, so the figures show how languages compare inside one model and are not meant for ranking models.

Gaps smaller than about 1 percentage point fall within measurement noise. Among these five languages, the spread is 0.4 points on Claude Fable 5.2, 0.5 on Claude Opus 5.6, 0.4 on Claude Sonnet 5.6 and 0.7 on Claude Haiku 5.5. The data therefore does not establish that any of the four models is better in Spanish than in German.